Fallback credit works by reclassifying tokens on a retry's bill, and only tokens that were read from the prompt cache qualify. In this Claude Messages API beta, a refusal returns a token that you send with a retry on another model. Once the credit is redeemed, the retry's `usage` reports the credited tokens under `cache_read_input_tokens` rather than `cache_creation_input_tokens`. Cache writes cost more than cache reads, so the move lowers the price. The refusal and the retry's other tokens are billed as usual.